**Q: Only getting 100 rows back from connector usage. How do I get the rest?**

100 is the default page size on the Claude API's Get Connector Usage endpoint, `GET /v1/organizations/analytics/connectors`. The `limit` parameter sets the number of results per page and accepts values from 1 to 1000.

```
GET /v1/organizations/analytics/connectors?date=2026-06-01&limit=1000
```

For further results, take the `next_page` field from the previous response and send it as the `page` parameter:

```
GET /v1/organizations/analytics/connectors?date=2026-06-01&limit=1000&page={next_page}
```

The `page` value is an opaque cursor rather than a page number, so pass back what the response gave you. Grouped responses paginate the same way. The endpoint is available to Claude Enterprise organizations and requires a key with the `read:analytics` scope.